The instrument-data-to-allotrope skill in Anthropic's bio-research plugin arranges detection and parsing of instrument files into three tiers. Tier 1 is native parsing with the allotropy library, which is the preferred route and is always tried first. Tier 2 is a flexible fallback parser, reserved for cases where allotropy doesn't support the instrument. Tier 3 is PDF extraction, meant for files that exist only as PDFs. The skill's default output is Allotrope Simple Model (ASM) JSON.